**How does a privacy-legal use-case triage end? Fixed menu of options?**

It ends with a menu, though not a fixed one. The use-case-triage skill in the privacy-legal plugin of Anthropic's claude-for-legal repository tells Claude to close with the next-steps decision tree defined under `## Outputs` in the plugin's CLAUDE.md file. That tree has five default branches: draft the X, escalate, get more facts, watch and wait, and something else. The skill calls these "a starting point, not a lock-in" and has Claude customize the options to whatever the triage just produced. The choice among them belongs to the attorney: "The tree is the output; the lawyer picks."